Having a draft fix ready before the on-call engineer opens the page is the aim of one setup that Anthropic described on April 14, 2026. A team points Datadog at the endpoint of a Claude Code routine, after which Claude retrieves the trace and correlates it with recent deployments. Anthropic names this pattern alert triage and lists it among the API routines that early users created.